**Keeping old data readable after a policy rewrite**

A newsroom archive-search team is swapping in a fresh policy on an AWS KMS key that has protected Claude data for months. The key was once attached to a workspace the team no longer thinks about.

With customer-managed encryption keys (CMEK), replacing the policy on a key that already protects data calls for an extra statement so Anthropic can still decrypt that data:

```json
{
  "Sid": "AllowAnthropicCMEKDecryptExistingData",
  "Effect": "Allow",
  "Principal": {
    "AWS": "arn:aws:iam::915198916910:role/anthropic-cmek-client-us"
  },
  "Action": "kms:Decrypt",
  "Resource": "*",
  "Condition": {
    "StringEquals": {
      "kms:EncryptionContext:anthropic:compartment_uuid": ["<COMPARTMENT_UUID>"]
    }
  }
}
```

The statement allows `kms:Decrypt` for Anthropic's role. Its condition must list the compartment ID of every workspace the key is attached to or was attached to, so the forgotten workspace's ID goes into the array along with the current ones.